**What is the tres-rollup-rules skill, and do I need anything set up before it works?**

The tres-rollup-rules skill is one of the skills in the TRES Finance plugin, which its README describes as the official TRES Finance plugin for Claude Code. The plugin as a whole covers blockchain accounting workflows, ledger management and transaction analysis, and this skill handles the part concerned with rollup rules, which consolidate repetitive sub-transactions into summary entries. It has one stated requirement: the TRES Finance MCP connector. The skill's frontmatter declares it like this:

```yaml
compatibility: "Requires TRES Finance MCP connector"
```

The skill sends its GraphQL queries through that connector, so you need it available in order to use the skill.